An error handler for thinking on the Claude API sees the same status and type across many different mistakes, so the message text is what tells them apart. Unsupported adaptive thinking, a `budget_tokens` value alongside adaptive thinking, and a rejected `display` value fall in this group. So do altered thinking blocks, bad or absent signatures, thinking placed in a `user` message, a cache breakpoint on a thinking block, and a request ending with thinking. Each returns a 400 `invalid_request_error`.